SEP-2085, the Model Context Protocol (MCP) proposal created on 2025-12-05, gives a reason for two procedural rules on governance amendments. The minimum comment period of five days exists so that affected parties can review a proposed amendment and provide input before voting takes place. The requirement that the Core Maintainers' vote be recorded serves transparency: it ensures accountability and leaves a historical record of the governance decisions that the project has made.